# Before and after: returning a Claude Tag channel to inherited values

A trial has ended in a Slack channel, and its overrides should go. This example uses Update Slack Channel in the Claude Tag API, which is in beta and limited to Claude Enterprise organizations.

**Before.** The channel stores its own `model`, `environment_id`, `guest_policy` and `instructions`. Its workspace stores only an environment and some instructions. The organization's Slack defaults, the broadest of the three levels, store none of these. It's an ordinary channel, without the extra level that a code channel or a channel shared across an Enterprise Grid can have.

**The request body.**

```json
{
  "settings": {
    "model": null,
    "environment_id": null,
    "guest_policy": null,
    "instructions": ""
  }
}
```

Each `null` clears a stored value so that inheritance resumes, and the blank string clears the instructions. Omitting these fields would have left the overrides in place.

**After.**

| Setting | Value that applies | Reason |
| --- | --- | --- |
| `model` | `null`, the product's default model | No level sets it |
| `environment_id` | The workspace's environment | Nearest level with a value |
| `guest_policy` | `{"type": "restrict"}` | Fallback when no level sets it |
| `instructions` | The workspace's text alone | Levels are joined, and only one has text |
| `enabled` | `true` | Left out, and no level sets it |

Without the workspace's values, `environment_id` and `instructions` would both resolve to `null`.

**Exceptions.** The body leaves out `reply_mode`. That setting uses only the channel's own value, is `null` when the channel stores none, and has its own rules for clearing. A restricted runner pool in `environment_id` also follows its own rules, so this example assumes that the channel's stored value isn't one.